**Q: Our Ruby code has always passed `user-profiles-2026-09-04` when calling beta user profiles. I assume it's harmless to leave that in after upgrading the SDK?**

It isn't harmless. As of Anthropic Ruby SDK 2.18.0 (2026-12-07), passing `user-profiles-2026-09-04` to the beta user profiles resource returned that older format, and the SDK's types do not describe it. Passing `user-profiles-2026-08-18` had the same effect.

Remove the old value if you want responses that match the SDK's types. From 2.18.0 the beta resource sends no beta value by default and has the same fields as the generally available resource, plus `policy_attestations`. To read or write `policy_attestations`, the beta value to pass is `platform-efs-attestation-2026-11-05`.